**After an hour of staring at failed GitHub MCP calls, I spotted that my agent's URL ends in a slash and the vault credential's doesn't. Have I found my authentication bug?**

No, the slash is harmless. Claude Managed Agents (beta) strips trailing slashes and default ports and lowercases the scheme and host on both URLs before matching them, so a difference of that kind never causes the failure.

You are looking at the right pair of fields, though. When an agent declares an MCP server and its calls don't authenticate, confirm that the credential's `mcp_server_url` refers to the same server as the agent's `mcp_servers[].url`. Read them side by side for a different path, a different subdomain or a non-default port, since any of those stops the credential from matching.